**Q: So if a clause is only arguably within our playbook's fallback positions, the escalation-flagger skill still sends it up for approval, correct?**

Correct, when the argument for it being inside is a stretch. The escalation-flagger skill in Anthropic's claude-for-legal commercial-legal plugin sorts contract terms into three groups against the playbook's fallback range:

- A term clearly inside the range needs no escalation.
- A term clearly outside the range, or one on the automatic-escalation list, is escalated.
- An uncertain term is escalated anyway, with the uncertainty noted explicitly.

The uncertain group covers terms that are ambiguous, terms that are novel, and terms that are "arguably inside the range but the argument is a stretch."